**Note to a teammate taking over the memory-prompt climb**

You are inheriting a hill-climb, a loop of edit, rescore and repeat against a fixed eval, on our Claude-powered research app. The prompt we tune tells subagents how to write a memory store, and the eval scores answers read from that store. Here is what I would do before spending a round.

Start by finding out how much an edit has to move the score to count. Building the store is stochastic, so leave the prompt exactly as it is, regenerate the baseline store two or three times, and score every copy identically. Treat the spread across those copies as the floor. An edit whose effect falls inside it has shown nothing.

The spread may turn out bigger than any single edit could plausibly shift the score. In that case you have two options. One is to generate K stores per variant and compare the means pooled over them. The other is to tune something nearer to the score, so the random build no longer sits in between.

Next, make sure your edits arrive. The subagents do the writing, and a model, effort or prompt setting can silently stop short of them, which would make every round on that setting a no-op. Verify that each subagent gets the parameters, and that the traces record subagent turns.

Those traces are also why I favored this eval. A tool-call trace, or an entry a variant wrote and then reused, shows why that variant won. An eval offering only a black-box score difference gives you nothing to attribute, and its gains may not generalize.